**Declaring ranges and defaults for MCP tool inputs**

To tell a client that a tool input must be a whole number within a range, or that it may be left out, a JavaScript server on the MCP TypeScript SDK chains `zod` methods. Claude's MCP quickstart limits a die to between 2 and 100 sides, and lets the number of dice run from 1 to 10, falling back to 1 when omitted:

```js
sides: z.number().int().min(2).max(100).describe('Number of sides per die (2-100)')
count: z.number().int().min(1).max(10).default(1)
```

These fields go together in one object, the tool's `inputSchema`, passed to `registerTool`.